**What happens at the end of each round?**

*First time using `/claude-api hillclimb` on a Claude-powered app. Once a round is scored, what determines whether it goes again, pauses or quits? I figured the budget was a hard cutoff.*

Every round closes with a decide step. It checks the stopping condition agreed in the plan. If you asked for check-ins and the interval has been reached, the loop reports and waits for you. Otherwise it runs another round.

The budget acts as a guide, not a wall. When the limit is near and the score is still climbing, or an obvious idea hasn't been tried, the right move is to say so and offer an extension rather than stop cold.